**Q: My screen reader reads out all the boxes and animations in Claude Code's terminal interface, which is exhausting. Is there a plainer output mode?**

Claude Code has a screen-reader mode that prints flat text with no decorative borders or animations. It is off until you ask for it, because the `axScreenReader` key is unset by default. Add this to `~/.claude/settings.json`:

```json
{
  "axScreenReader": true
}
```

Two side effects are worth knowing. Screen-reader mode draws with the classic renderer, so whatever you have in the `tui` setting does nothing while the mode is active. Background sessions are the exception: when you attach to one, it still renders fullscreen. Setting the key to `false` gives you normal rendering again.